When a developer addresses an issue flagged by Claude Code Review and the review comment is auto-resolved as a result, that comment is tallied in the organization's analytics. An administrator curious about how many comments ended this way can open claude.ai/analytics/code-review and read the count in the section labeled "Code Review feedback".